**I'm writing Dockerfiles for a Ruby worker and a PHP site that will both use Claude Platform on AWS. What are the install lines?**

Each language needs two packages: the Anthropic SDK and an AWS SDK package next to it.

Ruby pairs `anthropic` with `aws-sdk-core`:

```
gem install anthropic aws-sdk-core
```

PHP pairs `anthropic-ai/sdk` with `aws/aws-sdk-php`:

```
composer require anthropic-ai/sdk aws/aws-sdk-php
```

With those installed, the Ruby client is `Anthropic::AWSClient` (capital `AWS`, since `AwsClient` raises a `NameError`) and the PHP client is `Anthropic\Aws\Client`. If the containers construct the clients without arguments, provide `AWS_REGION` and `ANTHROPIC_AWS_WORKSPACE_ID` in their environment, as Claude Platform on AWS requires both values and defaults neither.